A bike rental company's pipeline gives each seasonal Slack channel a set of tools for Claude. Autumn arrives, and the developer needs to take the tools back from one channel but saved only the ID of the toolset.

The toolset is a Claude Tag Bundle, and each attachment of it to a channel or workspace is a Bundle target. Detaching needs two IDs: the target's (`btgt_...`) and the Bundle's (`capp_...`). Looking up where the Bundle is attached supplies the target ID and reveals any other attachments. In the Python SDK, with the Claude Tag API (beta, Claude Enterprise only):

```python
client = anthropic.Anthropic()

deleted_target = client.beta.organization.claude_tag.bundles.targets.delete(
    "btgt_011CZkZpBv9yQd6wKhAr8MnU1CZkZwPd5fSj8tMxUr3ZcH",
    bundle_id="capp_011CZkZjLP1cWxj5EtMmdgbq",
)
```

The target ID comes first, and the Bundle ID goes in `bundle_id`. The Enterprise Admin API key needs `write:claude_tag`.